Two partners run a small catering business, one on a Mac and one on a Windows laptop. They have read that an AI assistant can carry one conversation between their cost spreadsheet and their client slides, and they want to know if they qualify.

Anthropic set out the terms in its announcement "Advancing Claude for Excel and PowerPoint." At that time, the improved communication between Claude for Excel and Claude for PowerPoint, meaning conversation context shared across open files, was available in beta to all Mac and Windows users on paid plans. Skills in Excel and PowerPoint, which turn a complete workflow into a one-click action, were available on all paid plans.

Both partners' operating systems were covered, so the deciding condition was the plan. On a paid plan, each could use skills and try the cross-application feature, which was still labeled beta.